**Q: I've recruited for years, so let me check my reading. In the Lusha Talent Sourcing plugin for Claude, `leadership-change-sourcing` looks for the people underneath a departed executive, correct?**

Correct. According to the plugin's listing in the Claude marketplace, the `leadership-change-sourcing` skill is there to "Find people whose position changed because a senior leader above them left or was replaced." The people it finds are the ones affected by the change above them, and the description covers two triggers: the senior leader left, or the senior leader was replaced. The listing says to use the skill when the user asks who is in play after a leadership change or asks about executive departures. It is one of three skills in Lusha Talent Sourcing, alongside `keep-a-list-live` and `source-movable-talent`.